"First-use date not available from search result" is what a trademark triage should say when its search came back without that date, and guessing one is forbidden. The same discipline covers other details: registrations are never made up, USPTO registration numbers appear only if the search produced them, and marks raised by the user are labeled that way. These instructions to Claude against silently padding search results are part of the `/ip-legal:clearance` skill in Anthropic's claude-for-legal repository.